**Is a resilient model enough protection against hidden instructions?**

It is not. An agent reads content as part of its work, and that content can carry hidden instructions that redirect it. Claude has inherent resilience to such attempts on the models supported by Claude Managed Agents (beta), a list that includes `claude-fable-5-2` and `claude-haiku-5-5`. Resilience is a behavior of the model, and behavior does not count as a security control. What bounds the damage of a successful attempt is the deployment's security settings. The name of this risk is prompt injection.